**Finding the applied local configuration and its API keys**

To learn which saved local configuration Claude Desktop on third-party (3P) has applied, look at `_meta.json`. The configurations themselves sit beside it, one `<id>.json` file each. On a device whose secure storage is usable by the app, any API key in those files is encrypted for the operating system account that saved it. All of these files live in the local directory named `configLibrary`, which is the place the in-app configuration window saves to.